Quotes at a fabrication plant are going out slowly, and some inquiries never get bid at all. The sales director wants to know which part of the quoting workflow answers for which number.

Anthropic's Claude for Manufacturing plugin assigns these metrics in its `rfq-to-quote` chain, the skill that takes a request for quote (RFQ) through to a drafted quote. Quote turnaround has two owners: `customer-inquiry-intake` and `quote-build` hold it jointly. Hit rate belongs to `quote-build` alone, and so does the unbid book, which an RFQ joins when it is left to go quiet.

For slow quotes, the director looks at both skills. `customer-inquiry-intake` runs steps 1 to 5, after which the chain waits for the customer, usually the longest single stretch in turnaround. For questions about hit rate or unbid inquiries, the skill to examine is `quote-build`, which runs steps 9 to 11.